A cruise line's shore-excursion agent used to receive its replies as the model wrote them. After the company moved to a new proxy that accepts a different request style, each reply turns up only when it is complete. Nothing else in the setup changed.

The change of format changed a default. A self-hosted Claude Managed Agents server with `inference.provider: gateway` supports three values for `inference.gateway.format`, and `inference.gateway.streaming` defaults differently among them:

| Format | Streaming default |
| --- | --- |
| `anthropic-messages` | `true` |
| `bedrock-invoke` | `false` |
| `vertex-raw-predict` | `false` |

The old proxy took `anthropic-messages`, and the new one takes `bedrock-invoke`. Setting `inference.gateway.streaming` (`CMA_INFERENCE__GATEWAY__STREAMING`) to `true` makes the server send the format's streamed call, so replies arrive as the model produces them.

```yaml
inference:
  gateway:
    format: bedrock-invoke
    streaming: true
```

With `bedrock-invoke`, that streamed call goes to the configured URL plus `-with-response-stream`.